# Questions and Answers: The Zoho Show Plugin for Claude

**What is it, and how is it added?**
Zoho Show is a Claude marketplace plugin for creating, editing and managing presentation decks. The way to add it is the "Add to Claude" button on its listing at claude.com/marketplace/plugins/zoho-show.

**Does the plugin have tools for tables on slides?**
Yes, it has eight, each named with the prefix `createSdkPresentationSlideTable`. The endings are `Deletecolumns`, `Deleterows`, `Editcelltext`, `Insertcolumns`, `Insertrows`, `Mergecells`, `Setcelltext` and `Unmergecells`. Joining the prefix to an ending gives the full name, for example `createSdkPresentationSlideTableMergecells`.

**Which tools carry the word Anchoring?**
Five do. They are `createSdkPresentationAnchoringAlign`, `createSdkPresentationAnchoringDistribute`, `createSdkPresentationAnchoringFeasibility`, `createSdkPresentationAnchoringSnap` and `createSdkPresentationAnchoringStatus`.

**Which tools deal with presentation data?**
The Zoho Show plugin includes three data tools. `createSdkPresentationDataUpdate` and `createSdkPresentationDataBatchUpdate` both have Update in their names, and the third is `createSdkPresentationDataValidate`.

**How do these three sets compare in size?**
The slide table tools are the most numerous at eight, followed by the five anchoring tools and then the three data tools.

**Do the names follow the same pattern?**
All sixteen open with `createSdkPresentation`. Anchoring and data tools place the operation directly after their group word, as in `AnchoringSnap` or `DataValidate`. Table tools insert one more level, since Slide is followed by Table before the operation appears.